Agents built with Managed Agents on Claude Platform always think, meaning that Claude's reasoning step cannot be switched off for them. The option to turn off thinking exists on the Messages API alone, where it is set with `thinking.type`. For an agent, the substitute is effort: a developer lowers the effort on the agent's model.